**Worked example: what a second custom role adds, and what it can't**

Dana belongs to a Claude Enterprise organization, and her role is set to "Custom." Her groups give her two custom roles, Support and Engineering. An administrator configured each one on the Models tab of the role editor, the place for choosing a role's Claude models, the maximum effort level on each model, the default model, and the default effort level.

**Models.** Support grants one model and Engineering grants a different one. Model access is additive across roles, so Dana can use both. She also has Haiku models, which are always available and can't be disabled.

**Effort.** On a model that both roles grant, Support sets a lower maximum effort level than Engineering. The highest cap among her roles applies, which is Engineering's.

**A disabled model.** Dana asks for a model that is turned off at the organization level. Neither role can supply it, since the organization-level model setting is the ceiling.

**Write tools in Claude Cowork.** Both roles grant "Always allow" on a write-capable Slack connector tool, and the organization-wide tool policy is "Always allow" too. Dana still approves the tool per task in Cowork. A separate Cowork organization setting, Allow "Always allow" for connector tools, gates write-capable tools. It's off by default, custom role grants can't override it, and the approvals continue until it's turned on.

**A blocked tool in Claude Code.** The organization-wide policy blocks one Google Drive tool, which no role grant can reopen. Dana finds it marked as disabled in Claude Code, where connector permissions are enforced and blocked tools are rejected.